**Do routines in someone's DM with Claude survive offboarding?**

*From an admin: "I know Claude Tag channel routines outlast their creators. Same deal for scheduled jobs an employee created in a private chat with Claude in Slack?"*

No, those follow a different rule. A routine is standing work Claude runs, such as a scheduled job. When a person sets one up in a one-to-one direct message with Claude, it belongs to that person's account. Removing the person from your Claude organization turns those routines off. Channel routines, by contrast, keep running when their creator is removed from the organization, leaves the channel or has their Slack account deactivated, and remaining channel members can disable them.